An organization that wanted Claude to draw on its own workflows and domain expertise could, starting October 16, 2025, package them and upload the result through the `/v1/skills` endpoints of the Skills API. Uploads of that kind were called custom Skills. The same beta release of Agent Skills supplied prebuilt, Anthropic-managed Skills for .docx (Word), .xlsx (Excel), .pptx (PowerPoint), and PDF files. Either type depended on having the code execution tool enabled.